To connect an AI assistant to an organization's enterprise data intelligence platform, the Claude marketplace offers the Collibra plugin. The connection is made by Collibra's MCP server, whose listed capabilities cover data asset discovery, technical lineage, data classifications and data contracts. "Context and control for AI" is the tagline shown under the Collibra name on the plugin's page.